**How a fetched web page could end up in trusted memory**

An agent fetches a page containing hidden instructions, follows them, and saves harmful text to its memory store. The next session treats that text as something it legitimately remembered. In Claude Managed Agents, where memory stores are in beta, this chain is possible whenever a prompt injection succeeds and the store is writable. Web content is one entry point; prompts supplied by users and third-party tool output are others. Writable is also what a store becomes when its resource entry says nothing on the matter, because the `access` field defaults to `read_write`.